Users of a chat-style report builder complain that a paragraph prints twice whenever a long answer pauses and picks up again. The developer is tempted to throw away the repeated chunks as they arrive. Resumable Messages, in beta on the Claude API, repeat that text by design: the stream of a resuming request (one that sends back the resumption token) delivers the incomplete block again from its start, and marks that output with `replayed: true`.

The fix belongs in the display layer only. On screen, skip the output that the user has already seen. When assembling the block itself, use every delta, the replayed ones included. A completed block holds all of its output from every request, so the app never joins two parts of a block.